**`httpx.Timeout(120)` is not a total limit**

`httpx.Timeout(120)` in Python's `httpx`, like `timeout=(5, 60)` in `requests`, sets a per-chunk read timeout that restarts whenever a byte arrives. When polling Claude Managed Agents events over raw HTTP, a trickling response can therefore block the call indefinitely. Heartbeats, a wedged chunked-encoding body and a misbehaving proxy all produce such a trickle. Neither library includes a total wall-clock timeout. A hard deadline needs `time.monotonic()` tracked at the loop level, with any request that exceeds its time budget broken off or cancelled, for example by a watchdog thread or by `asyncio.wait_for()` around async `httpx`.